Clock agreement between Keycloak and the servers of a self-hosted Claude Managed Agents deployment is a prerequisite for accepting the deployment's workload authorization grants: the difference must stay below 30 seconds. When a call that must work shows an `answer` of `invalid_client` or `invalid_grant` in the session's deployment log, the clocks can be the cause. They are one possible explanation for those two values.